**Starting live translation in the Claude mobile app**

*New here. How do I actually turn on the in-person translator?*

You ask for it in a chat. Live translation is in beta on Pro, Max, and Ultra plans, in Claude for iOS (iPhone only) and Claude for Android. To begin:

1. Open Claude on your phone and start a chat.
2. Ask Claude to translate, for example, "Help me talk with someone who speaks French."
3. A card appears with two languages. Check them, and tap either one to change it.
4. Tell the other person that AI is translating and that the conversation will be saved as text in your chats, then put the phone between you.
5. Tap "Start."